**Decision guide: choosing a component of the Subbly Ecommerce Toolkit**

The Subbly Ecommerce Toolkit, a Claude marketplace plugin for the Subbly ecommerce platform, divides its work among named components. The questions below match common jobs to four of them, following the plugin's own descriptions.

**Has the user mentioned Subbly, or their Subbly store or shop?** The component called `subbly` applies. The plugin presents it as the place to start for any Subbly task, whatever the subject.

**Does the job alter what the store sells?** That belongs to `subbly-catalog`, which both creates and changes items. Its range takes in one-time products, gift cards and subscription products, along with variants, plans and prices. Bundles fall here too, whether fixed or build-your-own, and subscription boxes and kits are among them.

**Is the job about a discount?** Turn to `subbly-coupons`, which creates, changes and retires coupons and discount codes. A code can take off a percentage or an amount, make the first box free or cheaper, provide free shipping, or add free gift products to an order. Limits on who can use a code are also part of this component.

**Does the job concern a particular buyer?** Customers, orders and billing are looked up and managed through `subbly-customers-and-orders`. It finds a customer and edits their details, tags, consent, notes, saved addresses, pickup contacts and payment methods. Store credit is given or removed here as well.

Three similar-sounding items sit in three places: gift cards are listed under `subbly-catalog`, free gift products with an order under `subbly-coupons`, and store credit under `subbly-customers-and-orders`.